**Keeping credential files and variables from sandboxed commands**

Commands that run under Claude Code's Bash sandboxing can be prevented from reading a credential path, and can be started without a chosen environment variable. A path is written like `{ "path": "~/.ssh", "mode": "deny" }` in a `files` list, and a variable like `{ "name": "GITHUB_TOKEN", "mode": "deny" }` in an `envVars` list. Blocking `~/.ssh` has a side effect: sandboxed git operations over SSH may fail. Both lists belong to `sandbox.credentials`.